`description` and `created_by` handle missing values differently in a Managed Agents memory store object returned by the Claude API beta on Amazon Bedrock. An unset `description` comes back as an empty string. `created_by` is null when no creator was recorded; otherwise it identifies the caller that created the store, as in this example with an IAM role:

```json
{
  "created_by": {
    "arn": "arn:aws:iam::111122223333:role/ExampleRole",
    "role_id": "AROAEXAMPLEID",
    "type": "role_actor"
  }
}
```